**How can I prove our gateway isn't altering token counts on the way back to Claude Desktop?**

Pick one request and compare two copies of its `usage` object: the one in the LLM gateway's upstream response log, and the one that the client receives. They should be identical.

For Claude Desktop on 3P (third-party), the gateway has to return the provider's `usage` object unchanged on every response, so any difference is something to fix. Look closely at `cache_creation_input_tokens` and `cache_read_input_tokens`. A session counts the conversation's tokens from the latest response's `usage`, and without the cache fields it undercounts, which lets requests reach the provider's limit before the session compacts.